An exam-grading tool for schools pushed heavy volume through the Claude API in June, then sat almost idle all summer. In September the developer restarts it at June's pace and gets 429 errors, though the organization's usage tier is unchanged.

The Claude API applies a ramp limit, a cap on how fast token usage on a model can grow. It is based on the organization's highest per-minute usage of that model in the recent past, plus an allowance called a step. After a stretch of lower usage the ramp limit comes back down, so an old peak doesn't keep it high.

There is a floor. The limit never falls below a starting amount, even for a model the organization hasn't used recently. The grading tool should restart at a low rate and increase by at most one step each minute.